**What `validate_repository` and `validate_archive` take, return and leave untouched**

`POST /v1/organizations/plugin_marketplaces/validate_repository` reads a public GitHub repository. `POST /v1/organizations/plugin_marketplaces/validate_archive` reads an uploaded `.zip` of the marketplace directory, which suits private repositories and repositories on other hosts. These Claude Enterprise Plugins API endpoints answer with an identical report describing what a synchronization would do: whether `marketplace.json` is well-formed, which plugins would be skipped and for what reason, and which carry warnings. Neither one connects a marketplace, stores content, or adds an Activity Feed record.